**List Workspace Rate Limits with curl on Google Cloud (Anthropic managed)**

List Workspace Rate Limits is a beta Claude API endpoint that returns rate-limit entries for a single workspace. On Google Cloud (Anthropic managed), the full curl request looks like this:

```bash
curl https://claude.googleapis.com/v1/projects/$ANTHROPIC_GOOGLE_CLOUD_PROJECT/locations/global/claudeOrganization/invoke/v1/organizations/workspaces/$WORKSPACE_ID/rate_limits \
    -H 'anthropic-version: 2026-10-21' \
    -H "Authorization: Bearer $(gcloud auth application-default print-access-token)"
```

It sends two headers. One sets the API version to `2026-10-21`, and the other carries a bearer token printed from gcloud application default credentials.